Starting a brand-new Claude skill calls for a generated template directory, and one command produces it:

```bash
scripts/init_skill.py <skill-name> --path <output-directory>
```

An author working on a skill that already exists, where iteration or packaging is what is needed, can pass over this command. For any skill built from scratch, the instruction is to run it always. The rule is Step 3 of the skill-creator guide in the plugin-dev plugin (anthropics/claude-plugins-official), and the tool it names is the `init_skill.py` script.